Saving a vault credential is an example of a Claude API call that should happen outside a `limited` sandbox in Claude Managed Agents (beta), from CI, a server or your own machine. The same destinations take every other call on the move list whose result the agent doesn't need mid-session, that hands no work between agents and that no worker makes. Worker calls have a separate answer, which is to run the self-hosted worker on your own infrastructure.